**Q: Which offhand client remarks is Claude told to catch during a legal-clinic intake?**

Step 3 of `/legal-clinic:client-intake`, in Anthropic's claude-for-legal repository, has Claude listen for issues outside the current practice area and lists five cues:

- Worry about immigration status flags an immigration issue, even in a housing intake.
- A partner's threatening behavior flags domestic violence, family law or a protective order, even in a consumer intake.
- "I can't work because of my injury" flags a possible benefits or disability claim.
- "They're taking money from my paycheck" flags garnishment, a consumer/employment overlap.
- "The landlord said he'd call ICE" flags housing, immigration and a possible retaliation claim.